**Finding where a Claude Tag channel's guest policy is set**

To learn which settings level supplies the rule for what Claude does while a Slack guest is in a Claude Tag channel, read the channel with the Anthropic Terraform provider, which is in public beta at `anthropics/anthropic`. The levels are represented by six nested attributes: `default`, `slack_channel`, `slack_default`, `slack_grid_channel`, `slack_parent_channel` and `slack_workspace`. They sit in a read-only block that reports the origin of `guest_policy`, found in the `anthropic_beta_claude_tag_slack_channel` data source at this path:

```
sources.guest_policy
```